**How much can a connector's tool return in claude.ai?**

Roughly 150,000 characters is the most that a single tool result can hold when Claude calls an MCP (Model Context Protocol) server from claude.ai or from the Claude Desktop app. A developer whose search tool might return long documents has to keep each response within that amount. This ceiling is the maximum tool result size for connectors on those surfaces, and it differs from the token-based maximum that Claude Code uses.